**One filter, many spellings: External Storage lookups across Claude SDKs**

The Claude Admin API uses the term External Storage for the buckets registered under Enterprise Frontier Safeguards (EFS), including buckets held by a platform's customers. The list endpoint is `GET /v1/organizations/external_storage`, and it filters by customer through `user_profile_ids[]`. A user profile ID looks like `uprof_011CZkZCu8hGbp5mYRQgUmz9`, and the filter holds at most 10 IDs.

Each SDK spells the filter in its own way:

| Interface | Filter name |
|---|---|
| HTTP | `user_profile_ids[]` |
| Python, TypeScript, Ruby | `user_profile_ids` |
| C# | `UserProfileIds` |
| Go | `UserProfileIDs` |
| Java | `.addUserProfileId()` |
| PHP | `userProfileIDs` |
| Rust | `.user_profile_ids()` |
| CLI | `--user-profile-id` |

The differences are small enough to trip someone porting code. C# ends the name with `Ids`, while Go and PHP end it with `IDs`. Go starts with a capital letter and PHP with a lowercase one. TypeScript keeps the snake_case form that Python and Ruby use. Java's method and the CLI flag are both singular, and the flag is hyphenated.

One rule of the endpoint concerns the values and not the spelling: an empty entry in the filter matches storage that you, the platform, hold yourself. A blank value is therefore a real filter entry, and it brings your own storage into the results.